**We use Gateway-managed Claude Code with interactive sign-in. Why don't our console hooks or status line show up?**

Check whether you have an identity provider configured. When **Gateway-managed Claude Code** is turned on with **Interactive sign-in** and there is no identity provider, the gateway's own settings apply once a developer runs `/login` in Claude Code. From that point, neither `hooks` nor `statusLine` from the Enterprise Admin Console applies.

This isn't a problem with one machine's setup. It holds on any computer, so checking local managed settings or reinstalling the hook's program won't bring your console hooks back while that combination of options is in place.